Reading an incoming command channel message in the Zoom Video SDK for Web means handling a payload with `text`, `senderName`, `senderId` and `msgid`, all typed as strings, plus a numeric `timestamp`. The identifier field is spelled `msgid`, entirely in lowercase, and `senderId` is a string and not a number. According to the events reference in the Zoom plugin for Claude, the event that delivers this payload on receipt is `command-channel-message`.

```javascript
client.on('command-channel-message', (payload) => { /* handle */ });
```